The development container for a tabletop-game rules assistant holds four Anthropic tools: the app's Claude SDK client, the `ant` CLI, Claude Code for coding help, and a playtesting agent built on the Claude Agent SDK. The maintainer expects to configure sign-in four times.

One Workload Identity Federation profile is enough. A profile is a named configuration file, and a federation profile carries the parameters for exchanging an identity provider's JWT for a short-lived Anthropic token. The SDK and the `ant` CLI both read it. Claude Code and the Claude Agent SDK resolve the active profile in the same order (`ANTHROPIC_PROFILE`, then `<config_dir>/active_config`, then `default`), so they authenticate without additional setup.

The maintainer builds the non-secret `configs/dev.json` into the container image and sets `ANTHROPIC_PROFILE=dev`. Moving to another environment means naming a different profile, with no code changes.